**Glossary: five terms for reading about Claude Platform OAuth**

**Claude Platform OAuth.** The service through which people use their Claude account to approve what a product asks for. Users who already use Claude can then register without inventing another password, or cover usage costs from their own organization. It is a Beta Service, meaning prerelease software provided under your agreement with Anthropic (such as the Commercial Terms of Service) and the Service Specific Terms. Endpoints, parameters, and behavior can change during the beta, and it might not be suitable for production use.

**OAuth app.** The record that registers a product with Anthropic. An Admin of the developer's Claude organization creates it in the Claude Console, and the product gets a client ID from it. Its name, its logo, and what it asks for appear to customers on the approval page.

**Connection.** In Linked billing, the feature that lets customers pay for a product's Claude usage through their own Claude organization, a connection is the result of a customer's approval. One approval is enough. The connection ties that customer's organization to the app and lasts until the customer or the developer ends it.

**Authorization code flow with PKCE.** The standard OAuth name for the sequence that links a customer's organization to an app for Linked billing.

**Identity provider.** The system that issues tokens to the product's back end. Through Workload Identity Federation, the back end can present such a token to authenticate its requests to `auth.claude.com`. Any OpenID Connect issuer qualifies.